**Q: I'm drafting an on-call runbook. What steps bring back a disabled OpenTelemetry destination on Claude Platform?**

A destination is the OTLP endpoint that receives Claude API spans, and a disabled one receives none. Recover it in this order:

1. Fix the cause. Hovering over **Disabled** in the **Delivery** column shows the reason.
2. Go to platform.claude.com/settings/opentelemetry in the Claude Console, set the **Workspace** filter to **All**, and click the destination.
3. Click **Send test** to check the fix.
4. Click **Enable**.

Changing destinations in a Claude Console organization takes the admin role. Add two notes for whoever is on call. Until the next delivery, the column can still show **Failing** with the old error. Spans dropped while the destination was disabled aren't sent afterward.